Who uploaded a file, from which app, and with what sensitivity labels: an AI security server can base its verdict on these details when a member attaches a covered file on claude.ai. The member's ID, email address and group names are each included when available, the file's metadata comes along, and a conversation ID appears if the app supplies one. The file's content is left out unless **Send file content** is on. This request is called a file frame, and Inference hooks file checks (beta for Claude Enterprise) send it.